The working folder in Claude Cowork, a folder on the user's computer chosen for the task, is the place where Claude edits files directly. Documents are therefore built and revised there. Files kept in the cloud and reached through connectors (links to services such as Google Drive or M365) behave differently, because what Claude may do with them varies from one connector to the next.